A loan officer at a community lender meets applicants who seem able to repay but have little or no credit history. He would like to approve more of them, provided he can trust their documents.

Inscribe's AI Fraud Analyst, powered by Claude, does the checking. As Anthropic's guide "Building effective AI agents" describes it, the analyst detects fraud in images and PDFs, verifies applicant details through KYC (know your customer) and KYB (know your business) checks, and uncovers risky transactions. It provides an auditable risk report in approximately 90 seconds.

The guide says this enables financial institutions to expand access to creditworthy but underserved populations, and it names thin-file, unbanked and credit-invisible individuals. Those groups include the applicants with scant credit records whom the loan officer wants to serve.